Retrieval Augmented Generation (RAG) produces smaller prompts, because it includes only the relevant chunks (small pieces of a document) in what it sends to Claude. Prompt size affects both price and speed: larger prompts cost more money and take longer to process. As a result, the compact prompts from a RAG system mean faster processing and lower costs than prompts that carry an entire large document.